Version 0.55.0 of the PHP SDK is the minimum for automatic paging of Claude Admin API lists such as an Anthropic organization's members. From that version on, the result of the member list call offers `->pagingEachItem()`, which carries on past the first page. Choosing `->getItems()` instead gives only the one page that was fetched. The list call uses a PHP named argument for the limit:

```php
$client->beta->organization->users->list(limit: 10)->pagingEachItem();
```